**Q: The same "find the bug" prompt works on my mainstream-language files, yet Claude Fable 5.1 returned `stop_reason: "refusal"` on a file in a niche language. What's different, and what can I do?**

The language is a likely cause. That stop reason means the request was blocked by Claude Fable 5.1's safety classifiers, and lesser-known programming languages are one of the situations that make false positives (mistaken blocks of benign requests) more likely.

Supply context. Tell Claude Fable 5.1 what the language is and how it works instead of sending the code alone. One way to do that is to give the model access to the language's documentation. Check your phrasing as well: asking whether a program compiles without errors raises the false-positive likelihood too, so ask about bugs.